**Is test output safe to pass straight into a Claude tool result?**

*It's my own test runner producing the text, so I was going to drop its output into the `tool_result` unchanged. Any reason not to in an async tool loop?*

Treat that output as untrusted, and escape its angle brackets before you return it as a tool result. This applies to real tool output, such as test results, in an async tool loop, where your code calls the Messages API directly and runs slow tools in the background. The Python stand-in in Anthropic's tutorial only returns a fixed summary, but it carries a reminder for when you swap in real work:

```python
# Real output is untrusted: escape its angle brackets.
return f"{package}: 227 passed, 1 failed (test_login)"
```

Add the escaping step when you replace that line with an actual test run.